**Q: Which parts of a contract does the review-contract skill in Anthropic's legal plugin always look at?**

The review-contract skill in the Legal Productivity Plugin covers at minimum 12 clause categories: limitation of liability, indemnification, IP ownership, data protection, confidentiality, representations and warranties, term and termination, governing law and dispute resolution, insurance, assignment, force majeure, and payment terms. Twelve is the minimum coverage and not an upper limit.

For each clause, the skill has Claude assess it against the organization's playbook, or against generic commercial standards when the review proceeds without a playbook. Claude is also told to note whether the clause is present, absent or unusual.